**Approving a human-approval MCP tool from an Agent SDK application**

When an MCP server sets `_meta["anthropic/requiresUserInteraction"]` to `true` on a tool, the permission prompt has to reach a person. In Claude Code's non-interactive mode, an `allow` from `--permission-prompt-tool` is turned into a deny for these tools. An Agent SDK application has a route that works: it is expected to put the call in front of its user, and for that reason flagged calls are delivered to the SDK's `canUseTool` callback, which can approve them.